# Decision guide: reusing existing server definitions in the MCP Inspector

Model Context Protocol servers that are already configured elsewhere do not need to be retyped into the MCP Inspector. The right route depends on where the definition lives and whether it should end up in the catalog, the Inspector's writable server list.

**The servers are in another client, and you want them in the Inspector's list.** Use **Add Servers** on the Servers screen. It parses client configs from Claude Desktop, Cursor, Cline and VS Code directly. Imported entries merge into the active catalog. If an incoming id matches one that is already there, you decide whether to overwrite, skip or rename it.

**The server publishes an MCP Registry `server.json`.** Add Servers reads this file too. Before anything is saved, a launch preview lists the exact command the Inspector will run and the value of each environment variable it sets. Some variables alter what the command runs, with `NODE_OPTIONS` and `npm_config_registry` as examples. These are flagged as runtime control, and the server cannot be added until you confirm them.

**You want to test another client's setup and leave the catalog alone.** Skip the import and launch against the foreign file in read-only fashion:

```bash
mcp-inspector --config ~/Library/Application\ Support/Claude/claude_desktop_config.json
```

With `--config`, the file is served as-is. The Inspector never writes to it, seeds it or migrates it.

| Situation | Route | Catalog changed? |
| - | - | - |
| Client config to keep | Add Servers | Yes, merged |
| Registry `server.json` | Add Servers, after the preview | Yes, merged |
| Look without importing | `--config` | No |